A user who names an underlying asset and nothing else still gets a full option volatility analysis, because the remaining inputs have defaults: an at-the-money (ATM) strike, a 3M (three-month) expiry or tenor, and both calls and puts. Any of the three can be set explicitly, but the underlying cannot be skipped. These input rules belong to `/analyze-option-vol`, a command of the partner-built LSEG Financial Analytics Plugin.